A developer on a bank's internal tools team is reviewing how Claude produces spreadsheets for deal teams. She reads through the instructions for building financial data packs and asks what is actually supposed to create and edit the workbook file.

The datapack-builder skill in Anthropic's Investment Banking plugin hands that work to a second skill. Near the top, marked as important, it tells Claude: "Use the xlsx skill for all Excel file creation and manipulation throughout this workflow." The instruction covers both creating files and changing them, at every stage of the workflow.

The two skills connect in formatting as well. The datapack-builder skill takes its mandatory font colors from the xlsx skill: blue for hardcoded inputs, black for formulas and calculations, and green for links to other sheets.